Custom roles on Claude Enterprise plans are where admins set organization-level permissions for Claude Security, the beta feature that scans codebases for vulnerabilities. By configuring a role's capabilities, an admin decides whether that RBAC (role-based access control) role can create Claude Security projects, and whether it can view, triage, or manage all projects. A project is a group of up to eight connected repositories that Claude scans.